**Q: My team already has a pile of Terraform-style config. If I install the Turf plugin, can I actually run it from Claude Code, or does it only help me read the files?**

You can run it. The Turf plugin, a self-hosted infrastructure-as-code tool built on OpenTofu, lets you plan, apply and destroy Terraform-compatible configurations from Claude Code. Planning works out the changes, applying carries them out, and destroying tears down the infrastructure that a configuration manages. Not every step happens unattended, though. By default, Claude applies a low-risk plan itself and asks you before it applies any other plan or runs a destroy. Your AGENTS.md or CLAUDE.md file can change that default.